Leila's mobile team started a piece of work in #ios-team, and it moved into a Slack channel dedicated to that one job. Requests from the new channel were refused by her gateway, even though #ios-team was on the allow list.

A Slack channel dedicated to one piece of work is what Claude Tag calls a code channel, and it can use a different subject from the channel it was started in. The subject is the `sub` claim of the identity token Claude presents through Federated agent access, so a rule pinned to the #ios-team subject doesn't necessarily match the code channel's tokens.

Leila looks for the subject on the code channel's own page under **Claude's access > Channels**, or in her logs. If she takes it from a log, she first checks that it starts with her organization's **Subject prefix**, then adds it to the list.